An AI center of excellence is a specialized team dedicated to sustaining and expanding a company's AI capabilities. Anthropic's Enterprise AI Transformation Guide for Retail recommends two structural features for such a center. One is clear accountability. The other is cross-functional representation, which the guide says prevents siloed thinking. The advice is part of Step 3 of the guide, "Scale impact."